`session.thread_created`, `session.thread_status_running`, `session.thread_status_idle` and `session.thread_status_terminated` are the events of a workflow run's thread that also arrive on the primary stream in Claude Managed Agents (beta). A workflow run is an execution of an agent-written program, and the primary stream is the session's event stream. Message events are not copied there; they stay on the thread's own stream. For webhooks, a run's thread is treated like any child thread, and the server sends its thread webhooks the same way.